**Evaluating a coding agent built on Claude. The task description means nothing without the repo it works in. Is the environment part of the test case or part of the harness?**

It can be part of the case. For an agentic flow, an eval input may include the environment the agent runs in alongside the prompt: a container image, a workspace, or a path to a docker image. The guiding rule is that each case carries everything the flow's entry point (the function, endpoint or script that runs the agent) needs for one request. A case for your agent might therefore pair "fix the failing date parser test" with the path to a docker image that holds that repo. No fixed schema is required, so shape the case around what your agent consumes.